To produce a leveraged buyout model for a given company or deal, Anthropic's financial-analysis plugin has Claude load a skill called `lbo-model` and then build the model. The slash command that carries this instruction is `/lbo`. It belongs to the anthropics/financial-services repository on GitHub, whose README warns that nothing in it constitutes investment, legal, tax or accounting advice and that users are responsible for verifying outputs.